# Test plan for a Compliance API Activity Feed catch-up loop

The code under test reads the Activity Feed of the Claude Compliance API and fetches activities recorded since the previous poll. The cursor is a `first_id` saved from an earlier response.

```text
cursor = stored_cursor
loop:
  page = GET /v1/compliance/activities?before_id={cursor}&limit=5000
  store(page.data)
  if page.first_id is not null:
    cursor = page.first_id
  if not page.has_more: break
persist(cursor)
```

**Test 1: request shape.** Assert that the call goes to `https://api.anthropic.com/v1/compliance/activities`, sends `x-api-key: $ANTHROPIC_COMPLIANCE_ACCESS_KEY` and `anthropic-version: 2026-10-21`, and carries `limit=5000`. The `before_id` value must equal the stored `first_id` exactly, with no alteration.

**Test 2: several pages waiting.** Stub three responses whose `has_more` values are `true`, `true` and `false`. Expect three requests and three `store` calls. A client that stops after the first response fails. Pages come back adjacent to the cursor, so the first one is the nearest to the last poll and the two skipped pages are the newer ones, left unread until the loop finishes or another run starts.

**Test 3: cursor chaining.** With the same stubs, the second request's `before_id` must be the first response's `first_id`, and the third request's must be the second response's.

**Test 4: null `first_id`.** Return a page with `first_id` null and `has_more` false. The cursor keeps its earlier value.

**Test 5: timing of the write.** Count calls to `persist`. Expect none while `has_more` is `true` and exactly one after the loop breaks, holding the last cursor value.

**Test 6: new key, old cursor.** Swap the Compliance Access Key between two runs and reuse the stored cursor. The client must not discard it, because cursors survive key rotation.